A small veterinary software startup learns on Saturday that a support agent's tablet was stolen. The on-call developer wants to end the agent's Claude sessions, but nobody has created an Admin API key for the company's Claude Enterprise organization.

No key is required if an owner is reachable. On the Members page of claude.ai organization settings (https://claude.ai/admin-settings), an owner can choose **Sign out everywhere** for that member. The action ends the same sessions, trusted devices, and OAuth tokens as the Admin API's beta endpoint `POST /v1/organizations/users/{user_id}/sign_out`. It also removes the same push-notification registrations.

One case is excluded: an owner cannot apply the action to their own account. If the stolen tablet had been the owner's, they would sign out their own sessions from their account settings in claude.ai.